`managed` is a Claude Code plugin scope with one unusual property: you can update a plugin at that scope, but you cannot install to it. Across the `claude plugin` shell subcommands, `--scope` takes `user`, `project`, or `local`, and `claude plugin update` additionally takes `managed`. It is the only scope with this update-but-not-install restriction.

```bash
claude plugin update formatter@my-marketplace --scope managed
```